# Reply to a colleague: adding bash next to computer use

You asked where to look before giving our desktop agent a shell. We use Claude's computer use toolset on the Claude API, and the new `tools` array in Python would be:

```python
tools=[
    {"type": "computer_toolset_20260801"},
    {"type": "bash_20250124", "name": "bash"},
]
```

One trap first. Our agent loop, the cycle that runs Claude's requested actions and returns the results, is modeled on Anthropic's simplified sample, whose `tools` array declares the computer use toolset alone. It decides when to stop like this:

```python
tool_results = process_tool_calls(response)
if not tool_results:
    return messages
```

The `process_tool_calls` helper answers computer use member calls only, and a turn with no answered calls counts as complete. A response that holds just a `bash` call would therefore end the run early. We have to dispatch bash `tool_use` blocks in the same pass as the computer ones, and the same applies if we later declare the text editor tool.

For a full example to read, clone `anthropics/claude-quickstarts` from GitHub and open `computer-use-demo`, Anthropic's reference implementation. Three places matter:

- `Dockerfile` defines the containerized environment.
- `computer_use_demo/tools` contains the computer use tool implementations.
- `computer_use_demo/loop.py` is the agent loop that calls the Claude API and runs the tools.

The demo puts the whole environment in a Docker container for security and isolation, and it maps ports so that you can watch the desktop and interact with it. It also has a web interface for the container, loop and tools. To match our setup there, choose a model that supports `computer_toolset_20260801`, such as `claude-opus-5-6`, and then select the toolset under **Tool Versions** in the sidebar.